**Typing every data structure in an MCP server built on SDK v1**

Before a TypeScript server for the Model Context Protocol (MCP) is finalized, every data structure it uses should have a TypeScript interface, and `tsconfig.json` should have strict mode turned on. Both requirements appear under "TypeScript Quality" in the quality checklist of Anthropic's Node/TypeScript MCP Server Implementation Guide, which belongs to the mcp-builder skill in anthropics/skills. That guide addresses v1 of `@modelcontextprotocol/sdk`; new servers are directed to a separate v2 guide.